According to the `/validate-data` skill in Anthropic's Data Analyst plugin, every non-trivial analysis should be documented so that it can be reproduced. The skill supplies a markdown template for this. Under a title line, the template has eight sections, which run from the question being answered to the caveats a reader needs. Its headings are:

```markdown
## Analysis: [Title]

### Question
### Data Sources
### Definitions
### Methodology
### Assumptions and Limitations
### Key Findings
### SQL Queries
### Caveats
```